**Entry formats in the two `predefined_agents` lists**

`predefined_agents` appears twice in a `multiagent_20261001` block of a Claude Managed Agents agent (beta): once under `workflows` and once under `subagents`. Each list holds up to 20 agents. An entry points at another agent by ID or at the agent itself:

```json
[
  { "type": "agent", "id": "agent_01Lm4cV8yQ2tNs7XbKdR5h" },
  { "type": "self" }
]
```

The `self` entry reads back as the agent's own `id` and `version`. Another agent that has `multiagent` set can't go in either list. On Amazon Bedrock, the `multiagent_20261001` type isn't available.